**Skills, MCP, hooks, subagents... I'm lost. Which one do I reach for when Claude Code's built-in tools aren't enough?**

Match the extension to the need:

- **Skills** extend what Claude knows.
- **MCP** connects Claude Code to external services through MCP servers.
- **Hooks** automate workflows.
- **Subagents** take tasks that you want offloaded.
- **Claude in Chrome** is the extension you configure for browser interaction.

The built-in tools remain the foundation. Skills, MCP, hooks and subagents form a layer on top of the core agentic loop, the cycle in which Claude gathers context, takes action and verifies results. To reach an outside service, pick MCP; to have Claude interact with a browser, pick Claude in Chrome.